A finance partner reviewing a security budget wants a real example of what it costs to bring more log sources into view. The Vega case study on claude.com offers one. A top-four global bank had no visibility into three kinds of data: Amazon VPC Flow Logs, AWS CloudTrail and Microsoft 365 telemetry. The obstacle was price. Ingesting that data into a legacy SIEM, a security information and event management platform, would have cost an additional $6 million.

According to the case study, the bank gained that telemetry with Vega's cyber defense platform, which uses Claude as a reasoning engine. Vega's design explains the difference: the platform runs detection, triage, investigation and optimization directly on security data where it lives, without ingestion or centralization.